**The `.claude` directory**

A project's `.claude` directory holds its Claude Code agents, hooks, skills and settings. Everything in it is version-controlled with the project and reaches the team through normal Git workflows such as cloning, pushing and pulling. Skills live under `.claude/skills`, and the markdown files that define custom subagents live under `.claude/agents`.